**Avoiding a delayed first result when tool calls are mixed**

One response from Claude on the Messages API can ask for a real tool, such as `list_packages`, and for a pause at the same time. Pausing would hold back that tool's first result, so a loop for async tools replies to all the calls in the response immediately. An immediate reply also applies when a pause is the sole request but nothing is running in the background. Both rules govern calls to the `wait` tool, which is left unanswered only when it is called alone while another call is running.